**We want our own branded meeting interface on the web eventually. My instinct is to get Zoom's standard UI working first and customize later. Does the Zoom plugin's runbook agree?**

Yes, that matches its advice. The Meeting SDK Web 5-Minute Preflight Runbook, included in the partner-built Zoom plugin for Claude, says to "Choose default/full UI first, then move to custom UI after stable join/start." The condition for switching is that joining and starting meetings works reliably with the default or full UI. This guidance appears in the runbook's first step, where you confirm the integration surface for a Zoom Meeting SDK Web embed.